**Q: I'm new to writing Claude Code plugins and want my hooks to talk to things outside Claude Code, and maybe add some guardrails. Are there worked examples anywhere?**

Yes. The plugin-dev plugin in the `anthropics/claude-plugins-official` repository has a hook-development skill, and its advanced hooks reference, `references/advanced.md`, gives sample bash scripts for both goals. For connecting hooks to external systems it shows three patterns: Slack notifications, database logging and metrics collection. For security it shows another three: rate limiting, audit logging and secret detection. All six scripts begin by reading the hook's JSON input with `input=$(cat)`. The database, metrics and audit scripts record information and exit 0. The Slack script always denies the operation and exits 2, while the rate limiting and secret detection scripts deny only when their check trips.